**Two sample replies in my prompt. Is that the sensible ceiling?**

*I write product descriptions with Claude and always heard that a pair of examples is plenty.*

Including one or two examples is common among developers, but it isn't a ceiling. With Claude prompt caching, which reduces processing time and cost for a repeated prompt prefix, you can get even better performance by supplying 20+ diverse examples of high-quality answers. For product descriptions, that could mean strong samples across many categories, lengths and tones, since both variety and quality matter.

The same goes for guidance. Extensive lists of instructions and procedures can sit alongside the examples to fine-tune Claude's responses. Put all of this stable material at the start of the prompt, and keep the product being described after the cached portion.